**We're moving our OTLP collector to a new host. I assume I only change the URL on the Claude API telemetry destination and the auth header carries over?**

It won't carry over. The `endpoint_url` parameter of `POST /v1/organizations/telemetry_destinations/{destination_id}` sets the new base URL of the destination's OTLP/HTTP endpoint (up to 2048 characters, under the same rules as on create). A different hostname or port first removes every registered header, so supply the new endpoint's headers in that same request:

```json
{
  "endpoint_url": "https://new-collector.example.com",
  "headers": { "x-collector-key": "NEW_VALUE" }
}
```

Changing only the path keeps the headers. If the destination also has a `traces.endpoint_url`, a hostname or port change must set it to a URL with the new hostname and port, or to `null`.